**Q: In a back-and-forth chat over the Messages API, what do I do with thinking blocks from earlier turns? They're encrypted, so I assumed they were useless to me.**

Send them back. In a multi-turn Messages API conversation, each exchange includes the earlier thinking blocks (encrypted records of Claude's reasoning) together with the system prompt, the tools, and the earlier messages. That complete set gives Claude full conversational context.

Keep the surrounding content unchanged where preserved thinking applies, since the API returns an error when content preceding a prior thinking block has been modified. That rule holds for all API accounts on Claude Fable 5.2 and Claude Mythos 5.2, and for accounts created on or after August 31, 2026 (00:00 UTC) on Claude Fable 5.1, Claude Opus 5.5, Claude Sonnet 5.5, and Claude Haiku 5.5.